**`disabled_admin_request_types` and `member_usage_dashboard_visible`**

Both names are update types in the `updates` array of a `ClaudeOrganizationSettingsUpdated` activity, which the Compliance API returns from `GET /v1/compliance/activities`. `disabled_admin_request_types` tracks changes to which admin request types are disabled, and its `current_value` and `previous_value` are arrays of strings or null. `member_usage_dashboard_visible` records a change to the organization's member usage dashboard visibility setting, with values that are booleans or null.